During a code review at a language-tutoring company, a team lead notices that a colleague's Flutter app sets up its code for reacting to call events only after the lesson's video session has been joined. She wants to know where that setup is supposed to go.

The Zoom plugin, which is partner-built and kept in Anthropic's knowledge-work-plugins GitHub repository, answers this in its recommended lifecycle for Zoom Video SDK integrations in Flutter. Step two is to register event listeners and app state handlers, and the listener it names is `ZoomVideoSdkEventListener`. That step sits after the SDK is initialized with `initSdk(initConfig)` and before the app joins with `joinSession(joinConfig)`.

Her colleague's code registers the listener later than the plugin recommends. The lead asks for the `ZoomVideoSdkEventListener` registration and the app state handlers to be moved between initialization and the join.